**Update and notification settings of the Claude Code JetBrains plugin**

**Enable automatic updates** makes the Claude Code JetBrains plugin check for its own updates and install them, with the updates applied on restart. **Suppress notification for when Claude Command is not found** skips the notifications about failing to find the Claude command. Both are general settings, and both are reached through **Settings → Tools → Claude Code [Beta]** in the JetBrains IDE.